**Third-party plugin names in Claude Code's OpenTelemetry data**

Cost, token and API request data that Claude Code reports through OpenTelemetry began naming third-party plugins and their skills in version 2.1.348. The naming applies to users who are signed in to Claude. Anyone who wants those plugin and skill names left out of the data can set `OTEL_LOG_TOOL_DETAILS` to `0`.